Samir has an hour blocked off to try Claude Desktop on one test computer before his agency commits to a rollout, and he doesn't want to lose it to a missing prerequisite.

A single-machine pilot of Claude Desktop with Claude for Government has three things to confirm first:

- The test account has a seat tier. A seat tier decides which models a member can use and how much. An account marked Unassigned can sign in, but Claude Desktop offers it no models. An organization owner sets the tier from the Seat tier dropdown on the Users page.
- The device can reach Claude for Government.
- Samir has administrator rights.

With all three confirmed, he can open the app without signing in and enter the bootstrap address, which points the app at Claude for Government in place of claude.ai.